MCP tool output over 100,000 characters, about 25,000 tokens, gets special treatment in Claude Managed Agents (beta). The result from the Model Context Protocol (MCP) tool is not passed to the model whole. It is written to a file in the sandbox automatically. What the model receives is a truncated preview along with the file's path, and the model can read the full content from that file.